A piano-restoration workshop has no Kubernetes, just a server under the office stairs running Docker Compose so that Claude can reach its parts ledger. The freelancer who maintains it wants a quick way to see how long the connection's certificate has left.

In a Docker Compose install of a Claude Enterprise MCP tunnel, the server certificate is the file `data/tls.crt`. Change to the install's deployment directory, because the path is relative to it, and run:

```bash
sudo openssl x509 -in data/tls.crt -noout -enddate
```

The output is the expiry date. With the setup token or "Your own CA" option, it stays about 30 days away or more while the daily renewal works. If the workshop adds hosts, the command should be run on each one, because only the first host renews and new certificates are copied to the others.